If a workbook is too big for the browser, Excel on the desktop is the place to open it: browsers handle workbooks of up to 100 MB, depending on the subscription. A file that does open on the web still meets a second limit, as each request in Excel on the web is capped at 5 MB. Large reads or writes by Claude for M365 can fail there for that reason.